**`status: "failed"` for refused tool calls (Python)**

`status: "failed"` is what a tool function returns when the application declines a risky call from Claude because its records hold no approval. An accompanying `content` string explains the refusal. Your agent loop on the Claude API then puts both `status` and `content` in the `tool_result` block for that call. In an agent with async tools, a refund function might return:

```python
refund_id = "refund_2abc3def"
outcome = {
    "status": "failed",
    "content": f"Refund {refund_id} has no approval on record. Nothing was paid.",
}
```